Claude Opus 5.5 orchestrating Claude Sonnet 5.5 subagents was tested on Anthropic's internal defect-search benchmark, where the work exceeds one context window. Such work should be split into parts, with each part given its own session or its own subagent. The subagent setup cost about a third less than one Claude Opus 5.5 session per part at default effort, with about the same score. Swapping Claude Fable 5.2 in as orchestrator in place of Opus 5.5 raised cost by 19% and scored about the same.